Before launching a music shop's Claude connector, Henrik audits code that a teammate adapted from the TypeScript example Express server. The function that decides whether a login is genuine hasn't been touched.

That example demonstrates lazy authentication, where an MCP server demands sign-in only for protected tools, and its `isTokenValid()` is a stub that must be replaced with real verification. One option is to check the JWT: its signature, that `iss` matches the shop's authorization server, that `aud` equals the `resource` value advertised in the protected resource metadata, and `exp`. The other is RFC 7662 token introspection against the identity provider.

The function should refuse tokens issued for another service and return `false` for every token that fails. If it throws instead, the example answers `500`, even for public tools, and Claude starts sign-in only on a `401`.